`is_public` is an optional boolean (or null) on the `design_project_artifact_published` activity in the Claude Compliance API feed, `GET /v1/compliance/activities`. That activity records a Claude Design project's content being published as a claude.ai artifact. The field is true when, after the call, anyone with the link can view the artifact, and false when the artifact is not publicly viewable. Publishing does not imply public access: by default, only the person who published a new artifact can see it.